**Q: I'm new to this, so bear with me. If I never set up groups for seat types in Claude, does everyone just land on the lower seat?**

The default goes the other way: a user who isn't in any seat type group is assigned the highest available seat type. To control this, use the optional **Assign seat tiers to IdP groups** section when configuring group mappings for Just-in-time (JIT) or SCIM provisioning. Click "Add" next to each seat type and select the corresponding group from your Identity Provider (IdP). This applies to all plans except single-seat Enterprise.

On single-seat Claude Enterprise, seat type mapping does not apply. Every provisioned user automatically gets an Enterprise seat, provided one is available in your organization.